# Troubleshooting: Previews on the Session Thread Stream

These entries cover Stream Session Thread Events (`GET /v1/sessions/{session_id}/threads/{thread_id}/stream`), a Managed Agents beta endpoint of the Claude API, when the `event_deltas[]` query parameter is set. That parameter adds previews, meaning `event_start` and `event_delta` messages sent while an event is being produced.

## A preview starts and its final event never arrives

**Likely cause:** the model request ended early through an error or an interrupt. Such a request produces no final event at all.

**Fix:** watch for `span.model_request_end`. When a request is cut short, that terminal event is what closes the preview, so a client waiting only for the final event keeps its draft open.

## The thinking preview contains no text

**Cause:** this is the defined behavior. `agent.thinking` is a start-only value for `event_deltas[]`. It tells the client that the agent has begun extended thinking and does not stream fragments the way `agent.message` streams `content_delta` pieces.

**Fix:** treat the start as a status signal, and end that status when the `agent.thinking` event arrives, since that event concludes the preview. If the request ends early, clear the status at `span.model_request_end`.

## The assembled fragments differ from the finished message

**Cause:** deltas are delivered on a best-effort basis, so a draft built from them is not guaranteed to be whole.

**Fix:** when the final event is produced, replace the draft with its content. The final event holds the complete content, and it is the version to save or pass along.